**Finishing calls out of sequence**

If the second of two tool calls finishes before the first, the client can report it right away, even though the session is still `running`. Claude Managed Agents (beta) accepts answers in any order when async tools are on. The only exception concerns a single custom tool call awaiting confirmation: sending its output ahead of the decision is rejected with a 400 error. For such a call, send `user.tool_confirmation` and only then `user.custom_tool_result`.